# Code review: an overly strict `SKILL.md` validator

This pseudocode was proposed for an agent adding Agent Skills support. It checks the YAML frontmatter at the top of each `SKILL.md` file.

```text
parse frontmatter YAML; on failure: drop skill
if name differs from parent directory name: drop skill
if name is longer than 64 characters: drop skill
load skill
```

**The two name checks reject too much.** The Agent Skills specification does set strict constraints on `name`: it must match the parent directory, use a defined character set and stay within a maximum length. Lenient validation relaxes them on purpose so that skills authored for other clients still work. A mismatched name or one over 64 characters should produce a warning, and the skill should load.

**One check is absent.** A skill whose `description` is missing or empty should be skipped with a logged error, since disclosing a skill to the model depends on it.

**The parse gives up early.** Files written for other clients may contain invalid YAML, most often an unquoted value with a colon, like `description: Use this skill when: the user asks about PDFs`. Consider wrapping the value in quotes or converting it to a block scalar and retrying. Skipping is right once the YAML proves completely unparseable.

**Nothing is recorded.** Users should be able to see diagnostics in a debug command, log file or UI.

Suggested revision:

```text
parse frontmatter YAML; on failure: quote values containing colons, retry
if still unparseable: log error, skip skill
if description is missing or empty: log error, skip skill
if name differs from parent directory name: warn
if name is longer than 64 characters: warn
load skill
```